**Q: I already screen user messages in my Claude Agent SDK app, but what worries me more is the agent's own actions. How do I put a check on its tool calls?**

Use a `PreToolUse` hook. Hooks are callbacks registered on `ClaudeAgentOptions`, and `PreToolUse` is the type that gates tool calls, which makes it the pattern for tool-level guardrails: it guards what the agent does, as opposed to what the user sends.

That is a separate use case from the message checks. Screening incoming text belongs to a plain function called before the client starts or to a `UserPromptSubmit` hook, and checking the final answer belongs to a plain function on `ResultMessage.result`. In Python the callback signature is uniform across all hook types, so a `PreToolUse` callback also takes `input_data`, `tool_use_id` and `context`.